**`left_click`, `type`, `key` as a search batch**

`left_click`, `type` and `key` together perform a site search in one turn of Claude's browser use tool (`browser_toolset_20260801`). Each is a `tool_use` block with `"toolset_name": "browser"`, and their inputs in order are:

```json
{ "target": { "type": "ref", "ref": "ref_3" } }
{ "text": "install" }
{ "text": "Enter" }
```

Your application replies with a single `user` message of three `tool_result` blocks, each echoing `toolset_name` with a brief acknowledgment. Enter loads a results page, so the `key` result adds a `browser_state` block reporting the tab's updated URL.